**Q: My report says a colleague raised our workspace API limit to $50,000, which can't be right. The event shows `limit_usd: 50000`. That's dollars, isn't it?**

No, it is cents. On a `workspace_spend_limit_updated` activity from the Compliance API feed (`GET /v1/compliance/activities`), the `_usd` suffix is misleading: `limit_usd` and `previous_limit_usd` are both expressed in USD cents. A `limit_usd` of 50000 therefore means a threshold of $500 after the change, and a `previous_limit_usd` of 20000 would mean $200 before it.

Divide each value by 100 before you display it as dollars. Both fields are optional and may be null, so do the conversion only when a number is there.